On managed Kubernetes, an MCP tunnel proxy may log `IP validation failed: <ip> is not a private address` for an in-cluster MCP server. A possible reason is that the distribution assigns Service addresses from a range outside RFC1918. Running `kubectl get svc kubernetes -n default -o jsonpath='{.spec.clusterIP}'` shows whether that is the case. If the result lies outside the private ranges, find the cluster's Service CIDR and list it under `upstream.allowed_ips`. This applies to MCP tunnels on Claude Platform, in research preview.